**Q: How should I load a PDF from disk in Python before passing it to Claude on Amazon Bedrock?**

Read it as binary data. Open the file in `"rb"` mode (read, binary) and call `read()` to get its bytes:

```python
with open("./earth.pdf", "rb") as f:
    file_bytes = f.read()
```

This is the first step in sending a PDF to Claude on Amazon Bedrock. The variable `file_bytes` now holds the raw contents of `earth.pdf`, and those bytes are what the message carries. They go into the `"source"` field of the `"document"` object, the content block that represents a PDF in a user message:

```python
{"document": {"format": "pdf", "name": "earth", "source": {"bytes": file_bytes}}}
```

Replace `./earth.pdf` with the path to your own file.